**Q: Can Claude spot logic in a spreadsheet that the builder never wrote down, or does it just repeat the existing comments?**

It can go beyond the comments. In Claude Academy's inherited SaaS revenue model example, Claude raised three items the original author had left undocumented or only partly explained.

The formula `(Beginning + Ending)/2 * ARPU`, where ARPU is average revenue per user, averages the customer count because customers acquired mid-quarter bring in only partial revenue. Actual headcount in 2025 referenced the previous quarter's required number to model hiring delay; a comment mentioned the lag but not why it matters for forecasting. Finally, `MAX(Operating Income, 0)` prevents negative taxes on losses, an edge case that is easy to overlook.